**Who should retry a refused Claude request?**

If the replacement model depends on rules inside the application, the application should retry the refused request on another model with its own code. If instead the developer prefers that the SDK handle the second attempt, or finds that the beta server-side fallback feature of the Messages API doesn't cover their model or platform, the retry belongs on the client. The SDK-driven option for those cases is named client-side fallback.